**I figured `Read` deny rules in Claude Code only limit what Claude opens by itself. If I `@`-mention a denied file, it still gets attached, right?**

No. A `Read` deny rule also applies to attachments. Claude Code matches each on the path as named or the file it resolves to, and omits any match from the conversation. Four kinds are covered:

- **`@`-mentions** of files or directories: a refused file leaves no trace, and a directory listing drops the covered names.
- **Pasted images**, meaning an image whose path you paste or drag into the terminal prompt.
- **Changed files** that Claude Code re-reads after they change on disk.
- **IDE context**, the selection and open-file context that a connected IDE shares with a terminal session. This one is best-effort only.